The Otto Travel listing in the Claude marketplace suggests plain-language requests that address Otto by name. Under "Try asking:" it gives four examples:

- "Ask Otto to book me SFO to JFK Tuesday morning, aisle seat, under $600"
- "Otto, extend my Chicago hotel one more night"
- "Have Otto move my Thursday flight to Friday"
- "Otto, get me a midsize rental car at O'Hare Tuesday through Thursday"